**Q: Where can I see an agent's version history from the terminal? I don't have its ID memorized.**

Versions of one Claude Managed Agents agent come from `ant beta:agents:versions list` in the `ant` CLI, and that command needs the agent's ID in `--agent-id`. You can let the shell fetch the ID for you. The first line below lists your agents as bare IDs, one per line, and `head -1` keeps the first result. The second line hands that value to the versions command:

```bash
FIRST_AGENT=$(ant beta:agents list --transform id --raw-output | head -1)

ant beta:agents:versions list --agent-id "$FIRST_AGENT" --format jsonl
```

Keep in mind that `head -1` takes whichever agent is listed first. For a particular agent, put its own ID in `--agent-id`.